**Q: I assumed Qualified Health ran one automated benchmark, chose a model and moved on. Is that how it tests LLMs?**

It isn't. According to Anthropic's case study, Qualified Health continuously evaluates multiple large language models through an internal benchmarking process, and that process combines automated testing with structured review by practicing physicians. Models are assessed on three abilities: accurately extracting structured clinical information from complex source data, minimizing failure modes such as hallucinations, and providing traceable citations back to the underlying records. Justin Norden, who founded Qualified Health, summarized the priority this way: "Our focus is on precision and reliability."